**Q: I'm new to this market and the numbers alone won't mean much to me. Does TreppMCP give the AI any context for reading them?**

It does, through what Trepp calls the knowledge layer. TreppMCP is Trepp's connector on the Claude marketplace, and knowledge is one of its three layers, alongside data and analytics. This layer provides Trepp's research, market commentary and methodology, which Trepp describes as "the context behind the numbers." Trepp gives two purposes for including it. One is that your AI can interpret data the way the market does. The other is that the AI can point back to Trepp's published perspective.